**Q: Honestly, isn't a service account just an API key with a nicer name?**

They are different kinds of thing. On Claude Platform, a workspace API key *is* a credential. A service account (`svac_...`) is an identity that *has* credentials: it is the named, non-human principal that a service account key or a Workload Identity Federation token acts as. The practical gain shows up in auditing. Since each workload authenticates as a named service account, it is easier to work out which workloads acted as which service account.